An IT helpdesk team tracks its agent's memory cleanup jobs in a hand-maintained spreadsheet, which keeps falling out of date. Those jobs are dreams, the research-preview Claude Managed Agents feature that rebuilds a memory store from an existing store and past sessions, and the platform can enumerate them. In the Python SDK:

```python
for listed_dream in client.beta.dreams.list(limit=20):
    print(listed_dream.id, listed_dream.status)
```

The list covers the workspace's non-archived dreams, with the newest first. Pagination uses two parameters: `limit`, which defaults to 20 and allows at most 100, and the `page` cursor. Because archived dreams are left out by default, a complete history needs `include_archived` set to `true`. With that flag, the team's report shows jobs that were filed away as well as current ones.